Two Admin API keys from the same Claude Console organization can differ in their access to the Compliance API's Activity Feed. Picture an organization admin who creates one key while the Compliance API is off and a second key while it is enabled. Only the second key was created under the condition that grants feed access. What it carries, and what the first key lacks, is the scope named `read:compliance_activities`.